Anthropic's client SDKs for Claude Platform are language-specific libraries for sending requests to the Claude API. Python, TypeScript and C# each have one, and the list is longer than those three: the Claude Platform quickstart also has sample programs for Java, PHP, Ruby and Rust. The Client SDKs reference documentation covers the Python, TypeScript and C# libraries along with the other client libraries. An Anthropic SDK picks up the `ANTHROPIC_API_KEY` environment variable automatically, and when that variable is not set it uses the credentials from an `ant auth login` sign-in.